A freelance developer clones a client's project and opens Claude Code in it. Before agreeing to trust the folder, he wants to know which file sets up its hooks so that he can read them first. Claude Code 2.1.329 added a warning to the trust dialog, the prompt that asks whether to trust a folder. The warning says where that folder's hooks are declared.

A second hook warning in 2.1.329 concerns organizations that set hooks through managed settings. Suppose an administrator ships hooks that way and they fail to load for an analyst working in Claude Desktop. In Claude Desktop and other non-interactive hosts, Claude Code 2.1.329 shows a warning in the conversation itself when hooks in managed settings fail to load, so the analyst sees the failure there.